rustfmt and Clippy are the two code style tools of the Anthropic SDK for Rust: rustfmt handles formatting and Clippy handles linting. The contributing guide in anthropics/anthropic-sdk-rust asks contributors to run two repository scripts, `./scripts/format` and `./scripts/lint`, before they submit their changes.

```sh
./scripts/format
./scripts/lint
```